A contractor newly brought onto an online shop's infrastructure team has confirmed that a container died from lack of memory. She now needs to find how much memory it was allowed and where that number is written.

In the sample out-of-memory runbook from Anthropic's claude-cookbooks repository (`managed_agents/example_data/sre/runbooks/oom.md`, example data for the Claude Managed Agents cookbooks), this is the second triage step. The responder opens the service's Kubernetes deployment manifest, the file that defines the deployment, at this path:

```
infra/k8s/<service>-deploy.yaml
```

Inside it, the field to check is the container memory limit:

```
spec.template.spec.containers[].resources.limits.memory
```

That value matters because the runbook's next step compares it with the service's documented working set, meaning the memory the service needs in operation. A limit below that figure is one the runbook says to raise.